A recipe-planning service stores Claude's replies through a hand-written mapper that knows only text and tool calls, and joins neighboring text pieces for tidiness. Follow-up requests sometimes fail with a 400 error, though nobody edited the chat.

The mapper is the editor. On Claude API models with preserved thinking, such as Claude Fable 5.1, dropping unfamiliar block types, or reordering, merging, or splitting blocks, alters what precedes every later block, and the request can fail the prefix check. Return each response's complete `content` array in its original order.

Streaming has a similar trap. A custom parser can lose a thinking block that received no text, yet the block is complete, with encrypted reasoning in its `signature`:

```json
{ "type": "thinking", "thinking": "", "signature": "..." }
```

The Claude SDK's stream helpers retain such blocks, so using them avoids that loss.